Dragging between two points in Anthropic's beta Messages API browser toolset requires coordinates at both ends: the press happens at `from` and the release at `target`, and neither accepts an element reference. That action is `left_click_drag`. Placing the cursor over something with no click is more flexible, since its `target` is a `BetaBrowserClickTarget` that can be a viewport coordinate or an element reference. The tool for that is `hover`.

```json
{
  "name": "hover",
  "toolset_name": "browser",
  "input": {"target": {"type": "ref", "ref": "ref_7"}}
}
```